**The integrated terminal in Claude Desktop**

The integrated terminal in the Code tab of Claude Desktop lets you run commands alongside a Claude Code session without switching to another app. Open it by selecting **Terminal** or by pressing Ctrl+\` on macOS or Windows. It starts in the session's working directory, so commands see the same files Claude is editing:

```
npm test
git status
```

For a second terminal tab, click **+** above the terminal, then select **Terminal** if a menu opens.